**Two rows in my hillclimb eval were graded wrongly. Could I just write the corrected total into the variant's `metrics` field and leave the rows alone?**

That correction would never show up. In the hillclimb state schema (v2), `variants[].metrics` is only a fallback. Once a metric id appears in the `scores` of any example, the renderer ignores the per-variant value for that metric and computes the aggregate from `examples[].results`. One scored row is enough to trigger this.

Since your metric is graded per row, the number in `report.html` changes only when the rows change. Fix the two entries where they live, in the rep results of the affected examples:

```json
{"rep": 0, "scores": {"correct": 1}}
```

Here `correct` stands for your own metric id.